**Q: We work with the Australian release of SNOMED CT. Claude's SNOMED CT Terminology connector only handles the International edition, doesn't it?**

It isn't limited to that one. The SNOMED CT Terminology connector works across all editions of the SNOMED CT clinical terminology that are available on the connected backend, and its marketplace listing names the International, US and Australian editions among them. The condition matters: coverage follows what the backend offers. The connector acts as a proxy to a configured Snowstorm instance, so the editions Claude can work with are those available there.